**Why is `git grep` running under the C locale when Claude runs it on my Mac?**

Claude Code does that on purpose. On macOS, version 2.1.314 (October 30, 2026) changed `git grep` to use the C locale in most of the commands that Claude runs. The reason given was a reported memory leak in the regex library of macOS, which occurs on files that aren't valid UTF-8, and using the C locale avoids it. Two limits apply: the change is specific to macOS, and it covers most commands that Claude runs, not all of them.